A biology lecturer, Dr. Okonkwo, wants a few interactive charts for his students this term. What puts him off is the thought of moving between a chat window and other tools every time an app has to be made, put online or looked after.

The Plotly Cloud plugin in the Claude marketplace addresses that. According to its listing, it lets Claude create, deploy and manage interactive Dash data apps without the user leaving the chat. Dash apps are Plotly's interactive data apps, and Plotly Cloud is where the plugin deploys them. The claim covers three stages. Creating brings the app into being, deploying puts it on Plotly Cloud, and managing covers handling it afterwards. By the listing's account, the lecturer stays in his conversation with Claude for all three.